Sofia administers Claude Code for a team that reaches models through a third-party cloud provider. A developer reads about a freshly launched model, types its full ID, and gets `Model '...' not found`, although a friend on the Anthropic API is already using it.

Both experiences can be true at once. A newly launched model can be available on the Anthropic API before a particular provider or region offers it, so Sofia checks the typed ID against her provider's model catalog.

Meanwhile, the developer gets back to work by opening the picker and choosing a model available to the account:

```text
/model
```

Someone on the Anthropic API has one more remedy for this error, which is to use a model alias such as `sonnet` in place of the full ID. That advice is specific to the Anthropic API.